**Q: Do Managed Agents session transcripts disappear once a session ends? I figured zero data retention covered them, particularly with memory stores in a self-hosted sandbox.**

They don't disappear. Sessions in Claude Managed Agents (beta) are stateful resources, and a transcript persists until you delete it.

On zero data retention (ZDR), Managed Agents is not eligible, and memory stores in self-hosted sandboxes share that status. A single exception exists: self-hosted Managed Agents under Legacy ZDR. Running the sandbox yourself isn't enough without Legacy ZDR. This data-handling status applies to the `/v1/agents`, `/v1/sessions` and `/v1/environments` endpoints.